Opening `~/.claude/settings.json` to adjust something else, a freelance web developer finds a line he never typed: `"fastMode": true`. He recalls asking Claude Code for quicker replies yesterday. The line came from the `/fast` command, which turns on fast mode, Claude Code's option for speed at a higher cost per token. Running `/fast` writes `fastMode: true` to that user settings file. To undo it he can skip editing the JSON and run `/fast` once more, which turns fast mode off and deletes the key.

His colleague, who reaches Claude through Google Cloud's Agent Platform, sees different behavior. There, and on Claude Models on Google Cloud (Anthropic managed), `/fast` leaves the key unwritten, and Claude Code disregards any `true` already saved.